Hannah reviews code for a university's web team. She sees a route that accepts meeting notifications and asks how the app can tell that a request really came from Zoom. The Zoom plugin's meeting dashboard example, in anthropics/knowledge-work-plugins, checks the webhook signature by recomputing it with the app's secret.

```javascript
function verifyWebhook(req) {
  const signature = req.headers['x-zm-signature'];
  const timestamp = req.headers['x-zm-request-timestamp'];
  const payload = `v0:${timestamp}:${JSON.stringify(req.body)}`;
  const expected = `v0=${crypto
    .createHmac('sha256', process.env.ZOOM_WEBHOOK_SECRET)
    .update(payload)
    .digest('hex')}`;
  
  return signature === expected;
}
```

The signed string joins `v0`, the timestamp header and the stringified body with colons. Its HMAC-SHA256 hex digest, keyed with `ZOOM_WEBHOOK_SECRET` and prefixed with `v0=`, must equal the `x-zm-signature` header. A wrong secret or a modified payload produces a mismatch, and the handler then answers HTTP 401 with "Invalid signature".